After asking for a review of his shop's product pages, a pet supply manager dreads receiving a long, unsorted list of problems that he must decide on individually. The catalog-listings skill, which guides the merchant agent in Anthropic's anthropics/commerce-agents repository, tells Claude to present audit findings differently.

It gives three instructions: rank the findings by impact, attach a fix to each one, and group them by kind of fix. The stated purpose is "so the operator approves a pattern instead of working through complaints one at a time." The operator is the staff member working with the agent, here the manager. If many of his listings sit in a category that their records contradict, those arrive as one group with fixes attached, and listings with thin descriptions arrive as another.